Suppose a team wants Safety Cases delivered to its bucket but would prefer to leave out the readable copies of prompts and responses, or wants the two in separate buckets. Neither arrangement is available, because selecting a bucket for one kind brings the other kind to that same bucket. A single workspace setting in the Enterprise Frontier Safeguards beta covers both Transcripts and Safety Cases: **Safety Case and Transcript storage**.